**Working-style prompts for Claude Opus 5.6**

Working style on Claude Opus 5.6 responds to prompting in three areas. For research, it might read more than Claude Opus 5.5 with search or document tools; tell it to stay focused if that raises costs. For writing, it's more concise and in rare cases too terse for detailed work such as legal review; request full detail there. For plans, it might begin tool calls in agentic coding before stating its intent; ask for progress updates if users need the plan first. Add these prompts in new conversations, which avoids editing earlier turns.